# Worked example: asking for input, then starting an MCP task

A Model Context Protocol (MCP) server offers a tool that builds a long report, and it needs the user to choose a date range first. The server supports Multi Round-Trip Requests (MRTR, SEP-2322), in which it gathers input by answering with an `InputRequiredResult`. It also supports the Tasks Extension of SEP-2663 (created 2026-04-27; Final, and retained as a historical record rather than the current specification), in which it answers with a task handle. One `tools/call` may use both mechanisms, one after the other.

**Step 1: gather input.** The client sends `tools/call`. The server answers with an `InputRequiredResult` whose `resultType` is `"input_required"` and whose `inputRequests` ask for the date range. There can be one such exchange or several, and they are synchronous.

**Step 2: finish the exchanges.** A server that combines MRTR with task creation SHOULD resolve every MRTR exchange synchronously before it responds with a `CreateTaskResult`. The report server therefore holds off until it has the date range.

**Step 3: create the task durably.** The server stores the task. It MUST NOT return `CreateTaskResult` until `tasks/get` would resolve for the new `taskId`. If its storage is eventually consistent, it MUST wait for consistency first.

**Step 4: hand off.** The server returns `CreateTaskResult`, and execution becomes asynchronous. The MRTR phase is over, since any `resultType` other than `"input_required"` ends it, and the `inputRequests` keys from step 1 are now consumed.

**Step 5: poll.** The client calls `tasks/get` until the report is ready. Should the running task need more input, those requests belong to the task phase, which started with `CreateTaskResult` and maintains `inputRequests` keys of its own, independent of the earlier ones.